The `skills/` directory of the legal-clinic plugin, part of Anthropic's claude-for-legal repository, holds one folder per skill, and each skill is also a slash command of the form `/legal-clinic:<skill>`. Beside it is `CLAUDE.md`, the professor's clinic configuration, which is written by the cold-start interview (the professor's one-time setup). An excerpt of the layout:

```
legal-clinic/
├── CLAUDE.md                          # Professor's clinic config — written by cold-start
├── skills/                            # each skill is also the slash command /legal-clinic:<skill>
│   ├── cold-start-interview/          # Professor — one-time setup
│   ├── ramp/                          # Students — semester onboarding
```